**Microsoft Purview integration with the Claude Compliance API**

Microsoft Purview integrates with the Claude Compliance API, Anthropic's API for monitoring Claude activity from security and compliance tools. Purview surfaces insights from the Claude activity feed and from chat conversations, enabling scenarios within Purview Data Security Posture Management and Audit. It provides centralized visibility of activities across Claude Enterprise and Claude Platform, so organizations can understand how data is accessed and used in their Claude systems. For Claude Platform, the Compliance API supplies activity feed events only; conversation content (prompts and model responses) is not available there.